Which examples should accompany a ticket when customers ask about a very wide range of things? A static set might miss the mark, because a single Claude prompt can struggle to include enough examples for highly variable requests. Dropping them is a poor answer, since no other method improves classification performance as effectively. A developer could instead fetch the examples most relevant to the query at hand from a larger collection, using a vector database and similarity search retrieval.